Lena automates nightly reports with `claude -p`, Claude Code's non-interactive way of running. One job issues a `/model` command, and it now ends in a block with `(run /model interactively to confirm)` after the reason.

A PreModelSwitch hook, which answers model switch requests, replied `ask`, meaning that a person should confirm the change. A `-p` run can't show that prompt, so Claude Code blocks the switch and keeps the current model. The same condition appears as `confirmation required, and this session cannot ask` when the hook answered `ask` without a reason and the switch arrived as a control request, which has no way to display the confirmation prompt.

Lena can make the switch from an interactive session, where the prompt can be shown. For an unattended nightly job, the other fix suits better: changing the hook's decision for that model.